Terrence Ito is tired of learning about a code smell only when a CI pipeline fails or a pull request comes back with comments, long after Claude made the edit. The SonarQube plugin from SonarSource offers a way to move that check earlier. With Agentic Analysis enabled, the plugin's PostToolUse hooks run SonarQube analysis automatically after every file edit, with no manual invocation. SonarSource's stated aim is to catch issues the moment they are introduced instead of after a CI pipeline or pull request. There is a condition Terrence has to meet first: Agentic Analysis requires SonarQube Cloud, with those features enabled in his organization's admin settings. If his team runs SonarQube Server or Community Build instead, the plugin still works, but this automatic per-edit analysis is not available.